The initiating-coverage skill's Task 3 workflow, part of Anthropic's financial-services repository, says where peer financial data for a comparable companies analysis should come from. FactSet, CapitalIQ and Bloomberg are preferred. Company 10-Ks and 10-Qs supply actual reported figures. Yahoo Finance and Seeking Alpha are listed for consensus estimates, but only for the case where professional tools are unavailable.